**What happens to a message sent near the context limit**

When a user's next message could overload Claude's context window, the app holds that message back for the moment. It first hands Claude the existing conversation and asks for a summary. Once the summary exists, it takes the place of the old history, and only then does the held message reach Claude to be answered. Claude's reply therefore builds on the summary and not on the full transcript. This sequence of withholding, summarizing and resuming is compaction.